A computer science student has finished typing in the Java code for a small weather helper that an AI assistant should call, but there is nothing yet that a desktop app could launch. The Spring AI Java weather server for the Model Context Protocol (MCP) becomes a runnable file through this build command:

```bash
./mvnw clean install
```

The result is `mcp-weather-stdio-server-0.0.1-SNAPSHOT.jar`, which lands in the `target` folder. That JAR is the file an MCP host such as Claude for Desktop starts with `java -Dspring.ai.mcp.server.stdio=true -jar` followed by the absolute path. The project requires Java 17 or higher and Spring Boot 4.1.x or higher. The server speaks MCP protocol version 2025-11-25, so a client limited to 2026-07-28 cannot connect to it.